An apprentice in the estimating office has priced 100 parts and asks whether she can multiply everything by ten to price 1,000. The cost-buildup reference for the quote-build skill in Claude for Manufacturing shows why that fails: the cost lines behave differently across quantity breaks, the order sizes at which a price is given. Material scales roughly linearly with quantity. Labor scales with quantity too, but it often improves with a learning curve. Setup, the one-time cost of preparing a machine for the job, does not scale at all, since it is the same cost divided by more units. Multiplying the whole quote by ten would count setup ten times over, and the skill has Claude recompute its amortization at each requested quantity.